# Access and platforms in Claude Code 2.0.45 to 2.0.58

Claude Code is Anthropic's agentic coding tool: it understands a codebase, executes routine tasks, explains code and handles git workflows through natural language commands. Three releases in the 2.0 series widened the places where it could be used and the group of people who could reach a new model.

The first was 2.0.45, which added support for Microsoft Foundry. It also connected a session to Claude Code on the web: a message beginning with the `&` character was sent there as a background task.

Version 2.0.51 added the Opus 4.5 model and introduced Claude Code for Desktop, available at https://claude.com/download. Anthropic updated usage limits for Claude Code users in that release, saying the change was meant to give them room to try the new model. For Pro users, the route to Opus 4.5 at that point was to purchase extra usage.

That arrangement changed in 2.0.58, when Pro users received access to Opus 4.5 as part of their subscription. The order matters when reading about these versions: purchased extra usage came first, in 2.0.51, and inclusion in the subscription came afterwards.

Windows installations were affected by 2.0.58 as well. Managed settings began to prefer `C:\Program Files\ClaudeCode`, on the condition that the directory exists. The other location, `C:\ProgramData\ClaudeCode`, was given notice that its support would be removed in a future version.